**`availableModels` in managed settings for Claude Code**

`availableModels`, the Claude Code list of selectable model aliases or IDs, is accepted in any settings file: user, project, local or managed. An organization enforces it by deploying it in managed settings. Set there, the list applies to the `/model` command, the `--model` flag and the `model` key in a developer's own files.

```json
{
  "availableModels": ["sonnet", "haiku"]
}
```

Under the default prefix matching, the Default option can still resolve to a model outside the list; `enforceAvailableModels` restricts it too.